When a developer calls Claude Models on Google Cloud (Google managed) through the Anthropic SDK, the client needs Google Cloud credentials for the calling identity. The developer may have to run the following gcloud CLI command to prepare them:

```bash
gcloud auth application-default login
```

The mechanism that the SDK client relies on here is called Application Default Credentials.